# Design note: a streaming client for thinking on Claude Opus 5.6 and Claude Sonnet 5.6

**Goal.** Our chat client reads server-sent events from the Claude Messages API, shows thinking summaries when they exist, and aborts connections that have gone idle. These are the decisions behind its event handler.

**State follows the event order.** A stream opens with `message_start`, carrying a `Message` with nothing in `content`. Content blocks follow, each as `content_block_start`, then one or more `content_block_delta` events, then `content_block_stop`. One or more `message_delta` events adjust top-level fields, and `message_stop` comes last. We open a buffer at each block start and close it at the block stop.

**The idle timer resets on empty thinking events.** On Claude Opus 5.6 and Claude Sonnet 5.6, no summary text streams while the model thinks. A summary shows up only after a block's thinking is over, and a block may not get one at all. A timer that watched only for visible characters could therefore cut off a healthy request, so an empty `thinking_delta` counts as progress.

**Both `display` values share one code path.** With `display: "summarized"`, `thinking_delta` events bring a summary in their `thinking` field. With `display: "omitted"`, every `thinking` block still emits one or more of them, always with an empty string. The handler appends whatever string it receives.

**Signatures are saved.** Each `thinking` block finishes with a `signature_delta`, in summarized and omitted modes alike. Its `signature` is kept on the block, even when the block has no visible text.

**Usage is overwritten.** Token counts in the `usage` field of `message_delta` are cumulative, so the handler replaces its stored count with each new value and never adds them together.